The working folder in Claude Cowork is a folder on the user's machine that Claude reads from and writes to. For feedback synthesis, the user drags the relevant files into it, for example an NPS verbatim export, a support ticket CSV, sales call snippets and interview transcripts, and then points Claude at the folder. Claude reads those files and saves the finished Voice of Customer brief back to the same place.